**Controlling MCP tool search for all sessions on a runner**

To apply one MCP tool search setting across all the sessions a Claude Code self-hosted runner starts, configure it on the runner and not session by session. Each session inherits the environment of the runner that spawned it, so a value set there covers them all. In self-hosted environments, which Team and Enterprise plans can use in public beta, the variable to set is `ENABLE_TOOL_SEARCH`.